**Troubleshooting: the memory directory is empty in a self-hosted session**

*Symptom.* A Claude Managed Agents session in a self-hosted environment has a memory store attached. The session runs, yet the agent finds nothing in `/mnt/memory/<store-name>/`, and nothing syncs back to the store.

*First check: which worker executes the tools?* A memory store is content that Anthropic holds and copies into the sandbox for a session. The worker shipped in the `ant` CLI does not mount stores, and this symptom is its expected behavior.

*Fix while keeping the CLI.* The `--on-work <script>` flag of `ant beta:worker poll` runs a script of yours once for each work item, typically to launch a fresh container for the session. The usual entrypoint in that container is:

```sh
ant beta:worker run --workdir <dir>
```

For a session with memory stores, replace that entrypoint with the SDK worker and call `EnvironmentWorker.handle_item()` (`.handleItem()` in TypeScript, `.HandleItem()` in Go). The poller stays on the host, and the SDK worker services the claimed item inside the sandbox.

*Second check: the host.* Memory stores call for a POSIX system, meaning Linux or macOS, on which `/mnt/memory` is writable. Windows does not qualify, since memory files are opened with `O_NOFOLLOW`. Switching to the SDK worker also brings its own dependencies: `/bin/bash` at precisely that location for every language, plus `unzip` and `tar` on `PATH` and Node.js 22+ for TypeScript only.

*What you do not have to configure.* The SDK limits its file tools to the working directory plus `allowed_roots`, with `read_only_roots` blocking `write` and `edit`. `EnvironmentWorker` enters the session's memory store directories into these lists without your help.